The residency is the second stage of Anthropic's Frontier Deployed Engineer Residency, and it follows the program's 4-day intensive. For 12 weeks, each resident leads a Claude deployment at their own organization. During that time residents have cohort-based mentorship and support from Anthropic engineers. A final practical assessment comes after the 12 weeks end.